**Two branches for an event loop with custom tools and usage reporting (Claude Managed Agents)**

Consider an application on Claude Managed Agents whose agent looks up orders through a custom tool and whose dashboard shows consumption per session. Its event loop needs one branch for each job. Every time the agent calls the order lookup, the runtime code has to deal with the call, which arrives as `agent.custom_tool_use`. The numbers for the dashboard come from a different event, since usage lands on `span.model_request_end`.